**Decision guide: a Zoom RTMS connection just closed**

A bot built on Zoom's RTMS (Real-Time Media Streams) uses a signaling WebSocket, which opens with a handshake signed using HMAC-SHA256, and a media WebSocket, on which it subscribes to streams and sends keep-alive pings. The RTMS Bot guide in the partner-built Zoom plugin for Claude separates two kinds of closure by their symptoms.

**Did the connection close immediately after the handshake?** Treat it as a failed signaling handshake. The guide gives four checks:

- The code that generates the HMAC signature should match the Zoom docs.
- The timestamp should be current; a stale one is a suspect.
- `WEBHOOK_SECRET_TOKEN` should be the same as in the Zoom Marketplace config.
- The signaling URL should still be valid. It has a short TTL (time to live) and may have expired.

**Did it close with the message "Keep-alive timeout"?** The right response depends on the cause.

- With network congestion, increase `keepalive_timeout_ms`.
- With an overloaded server, increase `keepalive_interval_ms`.
- Verify that the ping/pong implementation, meaning the code for keep-alive pings and their replies, is correct.
- Check that no firewall or proxy is blocking the WebSocket pings.

The two branches call for different work. Every handshake check is a verification, and the guide lists no setting to raise for that failure. The keep-alive branch mixes tuning with verification: two settings can be increased, each under its own condition, and two further checks look at the ping/pong code and at the network path.